A command-line tool that drafts release notes already streams from the Claude API in TypeScript, but it logs every event object, and the terminal fills with structure instead of readable sentences. Its author wants only the words, printed as they arrive.

A Claude API stream contains several kinds of events, and the response text travels in one specific kind. In the TypeScript SDK, two checks pick it out: `event.type` must be `"content_block_delta"`, and `event.delta.type` must be `"text_delta"`. A delta is an incremental piece of a content block. When both checks pass, the new text is in `event.delta.text`.

```typescript
const stream = client.messages.stream({
  model: "claude-opus-5-6",
  max_tokens: 64000,
  messages: [{ role: "user", content: "Draft release notes for a bug-fix release" }],
});

for await (const event of stream) {
  if (
    event.type === "content_block_delta" &&
    event.delta.type === "text_delta"
  ) {
    process.stdout.write(event.delta.text);
  }
}
```

Every other event is skipped, so the terminal shows just the notes.